In C#, Go, Java and PHP, the place to find a Claude API request ID depends on how the call ended. After an error response, the Anthropic SDK error holds it: PHP uses `getRequestID()`, Java uses `requestId()`, and both Go and C# use `RequestID`. After a success, the ID and headers like `anthropic-workspace-id` or `anthropic-organization-id` come through the raw-response accessor. That accessor is `->raw` in PHP, `.withRawResponse()` in Java, `option.WithResponseInto()` in Go and `WithRawResponse` in C#.